**A note for your runbook if you suspended a constraint for EFS**

If the first apply of your Enterprise Frontier Safeguards (EFS, beta) setup file went through because someone briefly took `constraints/iam.allowedPolicyMemberDomains` off the Google Cloud project and reinstated it afterward, record that step. Each future apply that adds a grant or replaces one calls for the same removal beforehand and restoration afterward. The constraint stands in the way of customer-owned storage because it can list organizations but not single accounts. This temporary removal is called forcing account access.